Starting an AI generation job, polling it and writing the finished file to disk can be done in a single terminal command with @quickdesign/cli, the command-line interface for QuickDesign. On the video side, it covers Sora 2, Kling and Seedance 2.0, with reference-to-video and UGC among the options named in its README. For still images, the CLI uses Nano Banana and GPT Image.